**`BetaOrganizationTunnelToken` response**

`BetaOrganizationTunnelToken` is the object returned by the Claude Admin API's beta Rotate Tunnel Token endpoint (`POST /v1/organizations/tunnels/{tunnel_id}/rotate_token`) for MCP tunnels. In the example 200 response, `id` begins with `ttkn_`, `tunnel_token` holds the new value, and `type` is `"tunnel_token"`:

```json
{
  "id": "ttkn_bb97000eaec162831399ca9b6684a4fdf5be49ace5683057b017aab5c87e19e0",
  "tunnel_token": "eyJhIjoiRVhBTVBMRSIsInQiOiJFWEFNUExFIiwicyI6IkVYQU1QTEUifQ==",
  "type": "tunnel_token"
}
```

The endpoint is deprecated in favor of `/v1/tunnels` on the Claude API and will be removed after a migration window.